**We're about to give everyone Claude Code access. What did the companies with the quickest adoption do first?**

They invested in infrastructure before opening broad access. Anthropic's article "How Claude Code works in large codebases" reports that in the rollouts that spread fastest, a small team, sometimes a single person, wired up the tooling so Claude already fit developer workflows at first contact. At one company, a couple of engineers built a suite of plugins and MCPs (installable bundles and connections to outside tools and data) that were available on day one. At another, an entire team focused on managing AI coding tools had the infrastructure ready before rollout began. Anthropic says developers' first experience was productive rather than frustrating in both cases, and adoption spread from there.